Owen, a hobbyist astronomer, wrote a small program on his laptop that supplies his observation logs to an AI application. A friend told him he needs a "server", and Owen now assumes he must rent a machine somewhere.

The Model Context Protocol (MCP) uses the word differently. An MCP server is a program that provides context to MCP clients, the components that hold connections on behalf of an AI application. The term describes the program that serves context data regardless of where it runs, and MCP servers can execute locally or remotely. The filesystem server that Claude Desktop launches, for instance, runs on the same machine using the STDIO transport. Owen can build his log program as an MCP server and run it locally on the laptop in that way.